Timing decides which tool-related hook event to choose in Claude Code. A dangerous operation has to be stopped before the tool call executes, so a blocking hook goes on PreToolUse. Formatting an edited file or logging a command happens once the tool call has finished, so those hooks go on PostToolUse. In both cases the hook is a command that Claude Code always runs when the event occurs.